An operations director is handed a likely cause for a conveyor failure and asks how much real history stands behind it. He knows many of his technicians close jobs with "Fixed." or "Repaired." or "OK now."

The breakdown-diagnosis skill in Claude for Manufacturing answers by reporting coverage. It tells Claude to state what fraction of the relevant history carried usable close-out notes, since a field that exists is not a field that says anything. The skill's reference gives this sample wording:

> "Nine prior work orders on this asset. Four have substantive close-out notes; five say only 'repaired' or similar. The pattern below rests on those four."

Claude is also told not to over-read a terse note into a pattern. Following the plugin's shared file `absent-is-not-zero.md`, an empty note is not evidence of a simple repair.